**Q: While Claude Code was following up on my pull request after `/ship`, I got "Not run · permission denied". Did something break?**

Usually it means that a step was refused. A watch is Claude's ongoing work on a pull request, which starts after `/ship`'s review or when you type `/steward`. During a watch, `Claude Code did not run this` or `Not run · permission denied` tells you that Claude attempted a step and it was turned down, either by a limit on the watch or by one of your own rules or hooks. The same message also shows up when the watch had already ended. If Claude's messages mention "the fence", that is the name they use for the watch's limits.